# Incident review: the release job that held a broken zip

**Summary.** A Claude Enterprise team kept copies of plugin archives fetched through the Plugins API. When it went to republish an older version of an organization-owned plugin, the saved file would not open.

**Why the plan was sound.** An archive is served exactly as it was stored. For an organization-owned plugin in a `manual` marketplace, the file can go back up unchanged as a new version, provided it passes the upload requirements in force at that time.

**Finding 1: the job trusted the status code.** It logged `200` and moved on. An incomplete download can carry `200`, and the response does not report the archive's size. Nothing opened the file to test it.

**Finding 2: a good copy had been overwritten.** The job saved each file under its `Content-Disposition` name. That name is derived from the plugin's name and is not unique, so each download replaced the previous one.

**Finding 3: the job fetched everything nightly.** A version's files never change, and each download counts toward the limit on read requests, so the repeats spent requests on identical content.

**Fix (Python SDK, scope `read:plugins`).**

```python
import zipfile

path = f"{plugin_id}_{version_id}.zip"
with client.organization.plugins.versions.with_streaming_response.download(
    version_id,
    plugin_id=plugin_id,
) as response:
    response.stream_to_file(path)

with zipfile.ZipFile(path) as archive:
    if archive.testzip() is not None:
        raise RuntimeError(f"bad archive: {path}")
```

File names now combine the plugin ID and the version ID, and a version is marked as held only after its archive opens. The job lists a plugin's versions only when the plugin's `served_version_id` or `latest_version_id` is unfamiliar, then downloads the missing ones once each.